The 0.3.0 release of the anthropic-java-aws module, part of the Anthropic Java SDK, improved client logging. It shipped on 2026-05-11, and its changelog listed the change as a feature under the client scope, worded "improve logging." This was one of two features in that version; the other was the new AWS client for Claude Platform on AWS.